The beta value `mid-conversation-output-config-2026-07-01` enables per-message effort, the Claude Messages API beta in which a `system` message sets a new effort level mid-conversation. It normally travels as a beta header. With the Python SDK, `client.beta.messages.create` takes it in the `betas` argument:

```python
betas=["mid-conversation-output-config-2026-07-01"],
```

Amazon Bedrock (`bedrock-runtime`) is the exception. There the same string goes in the `anthropic_beta` array of the request body instead of a header.